Tight error bars can mislead when a Claude-powered app's eval scores reads against something the tuned prompt generated. If each prompt variant produces its index or corpus one time and all repeated runs share it, the interval describes rescoring noise only. How much a fresh generation from the same prompt would have differed is sampled once per variant and never reaches any of the hill-climb's gates, even though it may outweigh the rescoring noise. The hidden term is build variance, and one build per variant is the arrangement that conceals it.